Splitting billed output tokens into extended thinking and everything else requires knowing how many of them were thinking. The Claude Messages API began reporting that count on May 27, 2026, with no beta header needed. A cost dashboard that consumed streamed responses had to take the figure from the final `message_delta` event, the only event that carried the breakdown. The field to read was `usage.output_tokens_details.thinking_tokens`.